"Confirm Integration Surface" is the first step of the Meeting SDK Web Client View preflight runbook in the Zoom plugin from Anthropic's knowledge-work-plugins repository. In this step the developer confirms that the project is a Meeting SDK embed path for Web Client View, and not one that uses only a REST `join_url`. The step also advises choosing the default, full UI first and moving to a custom UI after joining and starting meetings is stable.